A freelance web developer pays for Claude Max and uses Claude Code through that account. While writing a description of her tools for a client, she finds Anthropic's list of compliance credentials and considers pasting it in as a statement about her own setup.

She should check the scope first. The Anthropic Privacy Center states that list (HIPAA-ready configuration, ISO 27001:2022, ISO/IEC 42001:2023, and SOC 2 Type I & Type II) for commercial products such as Claude for Work and the Anthropic API. Claude Free, Pro and Max are consumer products, and they are covered separately. That separate treatment also applies when accounts from those plans use Claude Code, which is exactly her case.

For her Max account, she should consult Anthropic's information for consumer products. The commercial list is the one to cite for Claude for Work or the Anthropic API.